A student trying the demo storefronts at a company hackathon is told that all model traffic must go through the company gateway. He would rather not edit any Python.

In the anthropics/commerce-agents repository, `ShoppingAgent` and `MerchantAgent` take an optional `client` argument. Without one, they construct `AsyncAnthropic`, which reads `ANTHROPIC_API_KEY`, `ANTHROPIC_AUTH_TOKEN` and `ANTHROPIC_BASE_URL` from the environment. Exporting the last two points the example APIs at a gateway, with no code change:

```bash
export ANTHROPIC_BASE_URL="https://llm-gateway.internal.example"
export ANTHROPIC_AUTH_TOKEN="your-token"
```

The base URL is the gateway's address and the token is his credential for it. The repository's deployment guide adds that an in-house gateway must serve `/v1/messages` with SSE streaming.